Luis writes software for an online language school. His listener has completed its handshake with Zoom, and he now needs the second connection, the one that carries the lesson's sound and picture, to survive a flaky start.

The Zoom plugin's RTMS (Real-Time Media Streams) bot example uses `connectMediaWithRetry(mediaUrl, signalingWs)` for the media WebSocket. It follows the same retry pattern as the signaling connection: up to `connection_max_attempts` tries, a wait of `connection_retry_delay_ms` between them, and a thrown error once all have failed. After `connectMediaSocket(mediaUrl)` succeeds, it makes two calls on the new media socket, in this order:

```javascript
const ws = await connectMediaSocket(mediaUrl);
console.log('[MEDIA] Connected successfully');
subscribeToStreams(ws);
setupKeepAlive(ws);
return ws;
```

`subscribeToStreams` requests the meeting's streams, and `setupKeepAlive` starts pinging the socket. Because both connections read the same two settings, Luis tunes their retries together.